A startup's CTO keeps hearing from her engineers that the backend should move to a new language, and she wants evidence before committing. The Claude Code Migration Kit begins with that question. She opens Claude Code in the target repo and pastes `prompts/00-feasibility.md` with its placeholders filled.

The result is a read-only report. It contains the case for leaving, a sketch of the kit's six migration steps for her repo, a verdict, and three committed calls: whether the work is structure-preserving (same architecture and data structures) or a redesign, what verification costs, and whether the tests survive. "Don't migrate" is a valid outcome, and nothing else in the kit matters until the report says go. After a go and the remaining setup, her team works `prompts/01`–`06` in order, one gate at a time.